**Q: I thought Claude for Government only logged you out for being idle, but I was typing the whole time and still got sent to sign-in. Why?**

Inactivity is not the only limit. Your agency or organization can set a maximum session length for Claude for Government in addition to the idle timeout. When a session reaches that length it expires even if you have been using it continuously, and the browser tab or application prompts you to sign in again. That would explain a sign-out in the middle of active work. You also won't find the old session in the web portal's **Sessions** tab afterward, because sessions that expire under either limit drop off that list automatically.